When Rahul registered an app with his company's identity provider, he entered a single return address on `localhost` with one fixed port. Logins to the LLM gateway from Claude Code use `127.0.0.1` instead, and the port changes from one login to the next.

Both behaviors are defaults of Claude Code's managed `inferenceIdpOidc` setting (v2.1.347 or later), which handles company-account sign-in to an LLM gateway. `redirectHost` sets the host in the redirect address and accepts `"127.0.0.1"`, the default, or `"localhost"`. `redirectPort` is a number that sets the port, and without it Claude Code picks a free port for each sign-in. Rahul can set both to match his registration:

```json
{
  "inferenceIdpOidc": {
    "clientId": "YOUR_CLIENT_ID",
    "issuer": "https://login.microsoftonline.com/YOUR_TENANT_ID/v2.0",
    "redirectHost": "localhost",
    "redirectPort": 8765
  }
}
```

The port 8765 stands for whichever one he registered.